**Q: I'm an Owner on our Claude Team plan and I'm adding a custom connector with an API key. Each member's own account permissions will still apply when they use it, right?**

No. On Team and Enterprise plans, when a custom connector (a connection from Claude to a remote MCP server) is set up with an API key or another fixed credential, every person who uses the connector reaches the service with that same credential. The service sees one shared key, so whatever that key can reach, members can reach through Claude. Before you paste anything in, get a credential limited to what members should access. If members only need one project's records, for example, a key with access to the whole account is too broad.